The `thinking.display` setting controls whether Claude Fable 5.2's progress updates, the notes it writes between tool calls, arrive with text. Setting `display: "updates"` returns a short summary of each update. That value is in beta and uses the `thinking-display-updates-2026-08-18` header. Setting `"summarized"` returns the updates along with summarized reasoning. With either value, the client should render the non-empty `thinking` blocks between tool calls.